**How to turn a Common Room drill-down into a segment**

These steps come from the manager-report skill in the partner-built Common Room plugin (anthropics/knowledge-work-plugins). A drill-down lists individual rep actions from `commonroom_query_analytics` in place of totals, and a segment is where a resulting list of records is saved.

1. **Drill down only when it is called for.** The skill does so when the manager asks, or for five rows in 1:1 prep. Keep the report's filters and use:

```
metrics: ["actions"]
groupBy: ["action"]
limit: 25
```

   The limit of 25 is a ceiling, since larger pages exceed the response size.

2. **Read the rows.** Each gives date, rep, action type, play, destination, `status`, contact email, domain and `recordId`. Failed sends are included, so show the status.

3. **Look up names sparingly.** Call `list_objects` with `id` and `properties: ["fullName","title"]`. That is one call per contact, so do it only for displayed rows.

4. **Offer a segment if the list is worth acting on.** Gather the `recordId`s, paging with the cursor until the list is complete. One segment holds one record type, so keep contacts and organizations apart.

5. **Ask before creating.** Show the name, record type and count, and use `commonroom_list_objects` to check whether a segment with that name exists.

6. **Create and fill it.** Call `commonroom_create_segment` with no filter, an `entityType` of `contact` or `organization`, and a name taken from the report and window. Add records with `commonroom_update_object`, up to 100 per call.

7. **Report back.** Say what was added and what was rejected, with the reason, then offer to enroll the contacts or add them to a call list through the contact-actions skill.